The `advisor` setting in a Claude Managed Agents `multiagent` block names a model that the session's primary thread can consult mid-turn. It takes no `max_uses`, `max_tokens` or `caching` options. The Messages API version, the advisor tool of type `advisor_20260301`, does support those options. Advisor support is in beta on both APIs.